Priya maintains an internal help tool built on LlamaIndex in Python, and her team lead asks her to have Claude write the answers. She considers writing her own glue code around the model calls and first checks whether LlamaIndex already offers a way in.

It does. The Claude Cookbook notebook "RAG pipeline with LlamaIndex" (March 1, 2024), which builds a basic document retrieval and question answering pipeline, uses LlamaIndex's `Anthropic` class as the LLM, the large language model in the pipeline. After installing `llama-index-llms-anthropic` and setting the `ANTHROPIC_API_KEY` environment variable, it runs:

```python
from llama_index.llms.anthropic import Anthropic

llm = Anthropic(model="claude-opus-5-5")
```

The identifier `claude-opus-5-5` selects Claude Opus 5.5. The class is imported from `llama_index.llms.anthropic`. The notebook then registers the object for the pipeline:

```python
from llama_index.core import Settings
Settings.llm = llm
```